To fit more into a single Claude chat, a user has to spend the existing space carefully. Working in projects, keeping project instructions short, clearing out project files no longer in use, switching thinking off where the model has a toggle, picking a lower effort level and disabling unneeded tools all help, and they stretch usage limits as well. None of these steps enlarges the space itself, because the context window, Claude's working memory for one conversation, has a fixed size for the plan.